# Side by side: a whole reply and a streamed reply from the Claude Messages API

The Claude Messages API can answer with one JSON body or with Server-Sent Events (SSE), a sequence of named events. Adding `"stream": true` to the request body selects SSE. The table compares the two modes over raw HTTP.

| | Non-streaming | Streaming |
|---|---|---|
| URL | `https://api.anthropic.com/v1/messages` | identical |
| Headers | `Content-Type`, `x-api-key`, `anthropic-version` | identical |
| Model in Anthropic's cURL examples | `claude-opus-5-6` | `claude-opus-5-6` |
| `max_tokens` in those examples | `16000` | `64000` |
| Stop reason | top-level `stop_reason` | `delta.stop_reason` in `message_delta` |
| Output token count | `usage.output_tokens` | `usage.output_tokens` in `message_delta` |

On the request side, only the body differs. On the response side, two values that a client tracks change location.

The first is the stop reason, which tool-use loops read. A whole reply exposes it to `jq -r '.stop_reason'`. The second is token usage, which a whole reply reports as `usage.input_tokens` and `usage.output_tokens`. With the reply stored in `response`, a shell reads them this way:

```bash
input_tokens=$(echo "$response" | jq -r '.usage.input_tokens')
output_tokens=$(echo "$response" | jq -r '.usage.output_tokens')
```

A stream delivers the stop reason and the output count together in the `message_delta` event:

```
event: message_delta
data: {"type":"message_delta","delta":{"stop_reason":"end_turn"},"usage":{"output_tokens":12}}
```

Here the stop reason, `"end_turn"`, is nested under `delta`, while `usage` sits beside `delta` and reports 12 output tokens.